Knowing which profile was in use beforehand is what lets you undo an admin sign-in to a Claude Console organization, since the sign-in makes the admin profile the active one in the `ant` CLI. Look for the asterisk in the output of `ant profile list` and record the name beside it. Later, when you are done with the `org:admin` token, reactivate that profile, bearing in mind that the admin profile's credential is still on disk afterward. For a profile called `default`, the command is `ant profile activate default`.